A bakery owner needs a morning baker and has never written a job ad. She already talks with Claude and wonders whether she can get an opening onto LinkedIn from there without paying for a listing.

LinkedIn Hiring Pro, a plugin listed in the Claude marketplace, fits this need. It helps eligible LinkedIn members draft, review, and post one free LinkedIn job from Claude. Two conditions matter for her. She must be an eligible LinkedIn member, and the plugin covers a single free job, so it suits her one baker opening rather than a series of ads. To begin, she opens the LinkedIn Hiring Pro listing in the marketplace and selects "Add to Claude." From there the work runs in three steps: drafting the job, reviewing it, and posting it.